The developer of a classroom grading tool wants Claude to loop over student records in a script instead of requesting them one by one. Her request currently lists only her own lookup tool, and she needs to know what else must be there.

The feature she wants on the Claude API is programmatic tool calling, which lets Claude call her tools from code. It has a prerequisite: the request needs the code execution tool, which runs Claude's code in a sandboxed container, and the tool version must be `code_execution_20260120` or later. In the Python SDK, she adds this entry to the `tools` list passed to `client.messages.create`:

```python
{"type": "code_execution_20260120", "name": "code_execution"}
```

The version goes in the `type` field. Her record lookup tool also needs `"allowed_callers": ["code_execution_20260120"]` before Claude's code can call it.